A freelance bookkeeper on Claude's Free plan types the same month-end summary rules into every new chat. A colleague tells her she can save those rules once so Claude applies them on its own, but she assumes that option needs a paid subscription.

It doesn't. The feature is Claude Skills, a way to package a working approach (a format, a set of standards, an example) that Claude loads when a matching task comes up. Skills are offered on the Free, Pro, Max, Ultra, Team and Enterprise plans.

Her plan is only half of the requirement. The setting called Code execution and file creation must also be turned on, because Skills run inside Claude's secure sandboxed computing environment. On her Free plan she checks that it is enabled in Settings > Capabilities, and then her bookkeeping skill has the environment it needs.